A freight-tracking company summarizes carrier emails using Claude Platform on AWS. Volume has doubled, so an engineer opens the Claude Console to ask for more capacity. A colleague told him to click **Request tier increase**, but he finds no button with that label.

On Claude Platform on AWS, the button on the **Rate limits** page is called **Request higher limits**. It serves for rate limits, which cap API use over a period of time, and for the monthly spend cap.

Using it takes permissions on two sides. The engineer needs the Admin role in the Claude Console, and he needs both of these IAM actions:

```
ListAccountRateLimitIncreaseRequests
CreateAccountRateLimitIncreaseRequest
```

Before trying again, he asks for the Admin role and has his AWS administrator grant him the two actions, since the role alone doesn't meet the requirement.